# Review comments on a runbook for a self-hosted Agent Proxy

The runbook under review describes Claude Tag sessions in a self-hosted environment, using a self-hosted Agent Proxy (public beta) and Anthropic-managed git, where Anthropic makes the session's GitHub requests. Three statements need changes.

> "Bodies never reach Anthropic."

This is too broad. Today the check, the description the proxy sends Anthropic before forwarding a request, leaves out request and response bodies, which pass directly between the proxy and the host. GitHub traffic the proxy relays is an exception. So is any request to an Anthropic host, which reaches Anthropic or the provider serving the site with its body. `code.claude.com/docs` and `claude.com/docs` are examples served by a third-party provider.

> "Our redaction settings hide tokens in GitHub URLs."

They don't. Settings that put `redacted-by-agent-proxy` in place of a header or query value don't apply to relayed GitHub traffic. The proxy sends each of those requests to Anthropic whole, and query string and body values stay in. Anthropic receives cookies, query string tokens, the request body, and GitHub's response.

> "A script can act as another GitHub account by setting `Authorization`."

For a relayed request, that token isn't used. The proxy takes out `Authorization`, `Proxy-Authorization`, and the headers you configured for removal. Anthropic then makes the request as the session's GitHub identity, with the session's Anthropic-managed git access. A script counts here when it trusts the proxy's interception CA (certificate authority), because the relay covers tools other than git under that condition.